To stop Claude from reaching one of your tools during a Claude Tag direct message (DM), go to your Claude account's connector settings and disconnect the connector for that tool. Every connector can be removed this way. While a connector remains in place, Claude's use of it in the DM is limited to the requests you make.